**When rewinding may not stop an MCP server's work**

Going back to change or rewind a message doesn't guarantee that work launched by that message has ended. If the message started a background task on a Model Context Protocol server, and that server gives no confirmation of the stop, the task could still be going. For Claude Code used outside the terminal, version 2.1.359 (January 5, 2027) introduced a warning that says so: the background MCP task may still be running.